Ms. Novak's assignment asks students to find three quotations from a text that support an idea. A few students cannot finish, and she is deciding between shortening the assignment and giving them a different activity altogether. The English language arts reference of Anthropic's `k12-lesson-differentiation` skill permits the first option and rules out the second. Reducing the number of text-evidence examples required of below-level students is an acceptable scaffold, for example finding 1 example instead of 3, but only while the task type is preserved. Switching to a different task type is not allowed. This matches the skill's wider principle that all tiers (below, at and above level) work with different supports, not different tasks. Her below-level students would still locate text evidence, just less of it.